A developer at a company that builds network security tooling has been approved to use Claude Mythos 5.1 (`claude-mythos-5-1`), a model available only to organizations verified through Anthropic's verification programs, such as the Cyber Verification Program. Before adding it to an alert triage tool, she wants to read how the model was tested for safety. She has been piecing this together from scattered search results and cannot find a report devoted to Mythos 5.1 alone.

What she needs is the system card, Anthropic's document on a model's safety evaluations and deployment decisions. Claude Mythos 5.1 shares one system card with Claude Fable 5.1, and it covers those topics for both models. The two are the same model, with the same specifications and pricing. She can read the joint card at https://www.anthropic.com/claude-fable-5-1-mythos-5-1-system-card.